A team whose test suite calls Claude both on engineers' laptops and in a CI pipeline has two authentication decisions to make. On the laptops, the recommended choice is to sign in with `ant`, the Claude API's command-line tool, although an engineer following the quickstart can pick an API key instead. In the pipeline, the method to set up is Workload Identity Federation, which also applies to code on a server with an identity provider.